**Worked example: a Python check for outdated Claude API settings**

A team keeps saved presets for the Claude API, each holding a model ID and optional request parameters. Before adopting API version `2026-10-21`, they write a plain Python check that flags two problems without calling the API.

```python
REPLACEMENT = "claude-haiku-4-5-20251001"

RETIRED_2024_11_06 = {
    "claude-1.0", "claude-1.1", "claude-1.2", "claude-1.3",
    "claude-instant-1.0", "claude-instant-1.1", "claude-instant-1.2",
}

REMOVED_PARAMETERS = ("temperature", "top_p", "top_k")

def check(model_id, parameter_names):
    problems = []
    if model_id in RETIRED_2024_11_06:
        problems.append(f"{model_id} is retired; use {REPLACEMENT}")
    for name in REMOVED_PARAMETERS:
        if name in parameter_names:
            problems.append(f"omit {name}; guide the model with the prompt")
    return problems

print(check("claude-instant-1.1", ["top_k"]))
```

The set holds seven IDs. Four are Claude 1 models, `claude-1.0` through `claude-1.3`, and three are Claude Instant models, `claude-instant-1.0` through `claude-instant-1.2`. All were retired on November 6, 2024, which means requests to them fail. A single constant is enough for the fix because every one of them has `claude-haiku-4-5-20251001` as its recommended replacement. The set covers only that retirement date, so models retired at other times need their own entries.

The loop looks at parameter names and ignores their values. API version `2026-10-21` removes `temperature`, `top_p` and `top_k`, and a request that sends any of them under that version returns a 400 error. The message offers no substitute parameter, since the recommended replacement is to leave the three out and steer behavior through prompting.

For the sample preset, the check reports two problems. The team swaps `claude-instant-1.1` for `claude-haiku-4-5-20251001`, drops `top_k`, and rewrites the prompt to say what the output should look like.